**Q: I assumed a careful contract reviewer should comment on every clause, so nothing slips by. Isn't that what the contract-review skill in Anthropic's Small Business plugin aims for?**

No. The contract-review skill instructs Claude to reserve red flags, its warnings for serious problems, for terms that are genuinely non-standard. When a clause is boilerplate (routine standard wording) and also fair, the instruction is to omit it from the summary. The skill's gotchas file gives the reason: over-flagging trains the user to ignore the summary. In its words, "If everything is a red flag, nothing is." An owner who sees warnings on ordinary clauses learns to skim past them, and the one unusual term loses its visibility.